**Q: My store screenshots feel off, but I can't tell which one is the problem. Can anything in the AppScreens plugin for Claude tell me where to start?**

Use the screenshot-audit skill. It reviews an app's App Store or Google Play screenshots and tells you three things: which one to fix first, why that one, and how to fix it. You don't need to submit a full set. According to the AppScreens plugin's listing in the Claude marketplace, screenshot-audit is meant for whenever a user wants feedback on their own store screenshots, a single screenshot or a caption, so a question about one image or one line of caption text fits it too.